`tools/list` is the Model Context Protocol (MCP) method with which a client finds a server's tools before using them. In protocol version `2026-07-28`, the request requires only the standard `_meta` fields. A sample result holds `"resultType": "complete"`, a `tools` array whose entries have `name`, `title`, `description` and `inputSchema`, the caching fields `"ttlMs": 300000` and `"cacheScope": "public"`, and `io.modelcontextprotocol/serverInfo` in `_meta`.

```json
{
  "jsonrpc": "2.0",
  "id": 2,
  "method": "tools/list",
  "params": {
    "_meta": {
      "io.modelcontextprotocol/protocolVersion": "2026-07-28",
      "io.modelcontextprotocol/clientInfo": {
        "name": "example-client",
        "version": "1.0.0"
      },
      "io.modelcontextprotocol/clientCapabilities": {
        "elicitation": {}
      }
    }
  }
}
```